**Four computer tools that carry no arguments**

Capturing the screen, asking where the pointer is, pressing the left mouse button and releasing it need no information from Claude. In the beta computer toolset of Anthropic's Python and TypeScript SDKs, these are `screenshot`, `cursor_position`, `left_mouse_down` and `left_mouse_up`, and none has input fields. Each still has an input type, imported from the same place as the types of all the other computer tools: `@anthropic-ai/sdk/resources/beta` for TypeScript, `anthropic.types.beta` for Python.

```typescript
import type {
  BetaComputerLeftClickInput,
  BetaComputerScreenshotInput
} from "@anthropic-ai/sdk/resources/beta";
```